**Comparison: how the build-connector skill weighs ways of getting data out of a tool**

When no native connector or MCP server turns up, Claude may face several alternatives. The discovery guide (`discovery.md`) for the build-connector skill in Anthropic's small-business plugin treats them very differently.

| Option | Standing in the guide | Points to weigh |
|---|---|---|
| Zapier | The build path | Bills per task |
| Scheduled export | The build path when Zapier lacks the tool | No expiring tokens, rate limits, vendor API changes or per-task bill; weak on latency, and fails quietly |
| Documented API | Context only, however clean it is | Never hand-built against |
| Manual CSV export | Workaround in the sample reply for a system with no API and no Zapier listing | Dropped weekly; recommended there as more reliable |
| Scheduled PDF report | Second workaround in the same reply | Automatic, but messier to parse |
| Screen-scraping | Ranked below an honest no with a workaround | A fragile build the owner cannot maintain |

The scheduled export is the entry most easily undervalued, and the guide insists it is not a lesser option. It relies on a capability many systems already have, which is emailing a report or dropping a CSV daily, weekly or monthly. Take a requirement such as "pull work orders each morning." The owner configures the export in their own settings and it arrives in a watched inbox, so Claude connects nothing and very little can break. Against a live integration, the guide says the export is often strictly better for a once-daily need.

For the export's setup and its staleness check, the guide points to section 3 of the skill's `paths.md` file.